Both forms of prompt caching, the feature that lets the Claude API resume from a stored prompt prefix, work with all active Claude models. Automatic caching uses one `cache_control` field at the top level of the request. Explicit breakpoints put `cache_control` on individual content blocks. No active model is limited to only one of the two. A restriction does exist at the platform level: Amazon Bedrock (`bedrock-runtime`) returns a 400 error for the top-level field, so explicit breakpoints are used there.